Whether a website's users can hand tasks on that site to a Claude service that works through an Anthropic-hosted browser depends on a decision by the site owner. If the owner permits this agentic browser traffic, users can ask those services to do the tasks; if the owner disallows it, they cannot. The traffic that the decision applies to is identified by the name Claude-Agent.